During a drill at a paper mill, the platform team took the company's own encryption key offline to see how their Claude Enterprise plugin manager would cope. It handled every `400` gracefully, then crashed on a `503` that nobody had planned for.

Both statuses belong in the plan. While a customer-managed encryption key is unavailable, the Plugins API answers archive downloads, plugin creates, version creates, and served-version changes with `400` and `cmek_key_disabled` or `cmek_key_network_blocked`. A delete of a library-marketplace plugin can return `400 cmek_key_disabled`. Reads and lists normally succeed with five encrypted fields set to `null`. Each of these affected requests, including the reads and lists, can also return `503`.

The fix is to give every one of those calls a `503` branch next to the `400` branch. Restoring the key clears the failures that the outage caused.